**Submission status and the detail page in the Claude directory dashboard**

The Claude directory submissions dashboard, at claude.ai/directory/manage, lists every submission from your organization along with its current status. Opening a submission shows its full details and any feedback from reviewers. When Anthropic requests changes to a connector, that feedback is posted on the submission's detail page, which is also where the author addresses it and resubmits.